**Training for life scientists who are new to AI**

Bench scientists, computational scientists and clinical scientists sometimes want to learn to work with AI but have no background in it. Prior AI experience is not needed for the Claude Academy course built for this group. Its stated audience is working scientists in the life sciences, and its title is AI Fluency for Scientists (beta).